**Family records and variant records in the commerce-agents backends**

A family record, in the backends of anthropics/commerce-agents, represents a product or listing sold by size, color or tier, and it carries `options`. Each variant of that product is a record of its own with `option_values` and `variant_of`. The cart takes a variant's id, and so do price or restock writes. The gates, which check provenance and caps, hold a family's id. `docs/backends.md` gives the mapping from common catalog models and says what to return for a figure the platform cannot supply.